Requests that a company sends straight to Anthropic, without a vendor in between, need no second approval if the company was already approved after applying from a vendor's link in the Verification Portal. What remains is setup. For example, a company approved while using Claude in a customer support tool prepares its direct requests by following Finish setup on the main apply page for Enterprise Frontier Safeguards, the beta program whose single approval extends to both routes.